Imagine that a handful of results from a bulk data-analysis run on Claude's Message Batches API stopped partway through their server tool work. Finishing them means sending the paused assistant content back, and normally the developer may choose a synchronous call or a new batch for this. Where the beta Resumable Messages feature was enabled on the request, a later batch is the route, carrying both the paused content and its resumption token. Results in this state are identified by `stop_reason: "pause_turn"`, and the resubmission follows the `pause_turn` continuation pattern.